# Questions about member-level usage in the Claude for Government Analytics API

**What does a usage row for one member contain?**
A request to `/gateway-api/v1/organizations/analytics/usage` in this beta API with `group_by[]=actor` returns rows with `starting_at`, `ending_at`, `group`, and `usage`. The member appears in `group.actor`:

```json
"actor": {
  "type": "user_actor",
  "user_id": "usr_00000000-0000-0000-0000-000000000000",
  "name": "Carol Demo",
  "email_address": "carol@agency.example.com",
  "deleted": false
}
```

**Which numbers come with it?**
The `usage` object separates input by its relation to the prompt cache: `uncached_input_tokens`, `cache_read_input_tokens`, and `cache_creation`, which divides cache writes into `ephemeral_5m_input_tokens` and `ephemeral_1h_input_tokens`. It also holds `output_tokens`, `total_tokens`, `server_tool_use`, and `requests`.

**Can I see what the member wrote?**
No. The name, email address, and figures are available, while conversations, files, and typed input are not.

**How do I narrow the report to one team?**
Pass their `user_id` values in `actor_ids[]`, which accepts up to 100. Copy the IDs exactly, since a wrong one silently produces no rows.

**Can I look at a single product or model?**
Yes. `products[]` takes `claude_code` for Claude Code, `desktop` for Claude Desktop, or `m365` for Claude for Microsoft 365. `models[]` takes up to 100 model names, written as the response writes them, such as `claude-sonnet-5-5`. A misspelled model also returns nothing and raises no error.

**What about people who have left?**
Their `deleted` field is `true` after deactivation or a move to another organization. To remove their usage, set `exclude_deleted_users=true`, which needs `group_by[]=actor` in the same request. The totals will be lower as a result.